Being newer does not put a model on the list for 300k-token output. Claude Opus 5.6, Claude Sonnet 5.6, Claude Fable 5.2 and Claude Mythos 5.1 are all absent from it. The models named are Claude Haiku 5.5, Sonnet 4.6, Sonnet 5, Sonnet 5.5, Opus 4.6, Opus 4.7, Opus 4.8, Opus 5 and Opus 5.5. With one of those, the larger limit is a beta feature of the Message Batches API, enabled by the header `output-300k-2026-03-24`.